Error wording can change without notice, so code must never distinguish one failure from another by comparing message strings. The wording still has a job: it should identify the option at fault, the origin of its value and the fix, with a separate message per failed check. The actual value belongs in that message, except when it is a secret. Both rules, the one against text matching and the one for actionable text, come from `CLAUDE.md` in Anthropic's `anthropic-sdk-rust` repository.